**How to launch a campaign with Opus Growth**

Opus Growth is a Claude marketplace plugin for managing ad accounts by chat. The steps below follow the behavior that its listing describes.

1. Write a brief. Opus Growth says it turns a brief into a campaign on Google Ads, Meta Ads, Microsoft Advertising, TikTok Ads or LinkedIn Ads.

2. Read the preview. Each change appears as a preview before anything happens in the account.

3. Confirm. A change is applied only once the user has confirmed it.

4. Note the starting state. A new campaign on Google Ads, Meta Ads, Microsoft Advertising or ChatGPT Ads begins paused. A new LinkedIn Ads campaign begins as a draft.

5. Check that sales will be counted. The listing says Opus Growth catches uncounted sales by examining conversion tracking in Google Ads, Meta Ads, Google Analytics 4 (GA4) and Google Tag Manager together.

The plugin's listed tools are named by platform and action. Google Ads has `google_ads_create`, `google_ads_edit` and `google_ads_read`, and the same create, edit and read trio is listed for `chatgpt_ads`, `apple_ads`, `business_profile` and `ai_server`. For LinkedIn Ads the list includes `linkedin_ads_create` and `linkedin_ads_edit`, and for analytics it includes `google_analytics_create` and `google_analytics_read`.